**Q: Ugh, my Model Context Protocol proposal sat around for months, and now the pull request is closed and marked `dormant`. I guess that's a polite rejection and I have to start over?**

A: It isn't a rejection, and you don't need to start over. When a Specification Enhancement Proposal (SEP) has gone 180 days without a sponsor, the Core Maintainers mark it `dormant` and its PR is closed. That differs from `rejected`, which means the Core Maintainers declined the proposal.

To revive it, find a sponsor and reopen the same PR, which returns the SEP to `draft`. Sponsorship comes from a working group or from the Core Maintainers, and most proposals start with the working group that covers the area.